Kenji, a backend engineer, has flipped the switches in the guided demo of Anthropic's `anthropics/agent-sdk-workshop` repository and seen the company briefing improve. Watching output is not enough for him, though. With limited time before a design review, he wants to know which piece of code deserves careful study.

The answer is `agent.py` in the `01-guided-demo` folder. That Python file is the demo's entry point, and its `build_options()` function is the lesson that the Agent SDK workshop wants learners to read. Kenji should open it and go through that function, leaving the file unchanged. Edits belong only in `config.py`, which holds the three toggles `ENABLE_TOOLS`, `ENABLE_SUBAGENTS` and `ENABLE_MEMORY`.